Claude's health features on iOS read and analyze data from Apple Health. They help a user understand fitness patterns, track progress toward goals and visualize trends with native charts. The features are in beta, are available on Pro, Max and Ultra plans only, and are currently limited to users in the US. Access is read-only: Claude cannot write or modify entries in Apple Health. Claude is not a medical device and cannot provide medical guidance, so a licensed professional should always be consulted.